**Values accepted by `result` in a Managed Agents `user.tool_confirmation`? And can I attach a note either way?**

`result` is either `'allow'` or `'deny'`. A note is possible only on a refusal: the optional `deny_message` field is valid with `result: 'deny'` alone. Its text is surfaced back to the agent, so use it to tell the model why the call was turned down. In the TypeScript SDK for Claude Managed Agents:

```ts
await client.beta.sessions.events.send(session.id, {
  events: [{
    type: 'user.tool_confirmation',
    tool_use_id: event.id,
    result: 'deny',
    deny_message: 'Do not push to main; use a feature branch.',
  }],
})
```

`event` is the tool-use event that carried `evaluated_permission === 'ask'`. Leave `deny_message` out when you allow a call.